**`jq` in Bash status line scripts for Claude Code**

`jq` is the tool that Claude Code's Bash status line examples use to parse JSON. Claude Code sends session data to the script on stdin, the script stores all of it with `input=$(cat)`, and each field is then extracted by piping that variable to `jq`. The same examples are also available in Python and Node.js.

```bash
#!/bin/bash
input=$(cat)
MODEL=$(echo "$input" | jq -r '.model.display_name')
echo "[$MODEL]"
```